A developer is building a dashboard that shows every CI/CD pipeline run her Model Context Protocol (MCP) server is handling, and she keeps a spreadsheet of job IDs to know what to check. The `tasks/list` method in SEP-1686 (Tasks, created 2025-10-20) covers this need. A task tracks the execution state of a request, and this method returns tasks in pages:

```typescript
{
  tasks: Array<{
    taskId: string;
    status: TaskStatus;
    keepAlive: number | null;
    pollFrequency?: number;
    error?: string;
  }>;
  nextCursor?: string;
}
```

`keepAlive` is the retention time in milliseconds, with `null` meaning unlimited. `pollFrequency` suggests a polling interval in milliseconds, and `error` holds a message if `status` is `failed`. She keeps fetching pages until `nextCursor` is absent, which means no results remain. SEP-1686 is a historical record of the experimental feature in the `2025-11-25` specification, so the current specification governs new work.